A client that calls `POST /v1/organizations/tunnels/{tunnel_id}/reveal_token` on the Claude Admin API finds the MCP tunnel's connection token in the string field `tunnel_token` of the response. Two other fields sit beside it: the string `id`, which identifies the current token value, and `type`, whose value is always `tunnel_token`. Together the three make up a `BetaOrganizationTunnelToken` object. This Reveal Tunnel Token call is deprecated, with removal to follow a migration window and `/v1/tunnels` on the Claude API as its successor.